**A `minimum` in the schema and a Rust client talking to Claude**

Picture a quantity field declared with `minimum` in a schema file that a Rust service loads for Claude structured outputs. The API does not support that constraint, and unsupported schema features produce a 400 error. Deleting the keyword is one way out. The other keeps the rule in the schema by relocating it to the field's description, which the Claude Rust SDK does when the schema is passed through `anthropic::json_schema::transform()` ahead of sending.